# Proxy settings in Claude Desktop v20.24353.0

Two settings name the outbound proxy for Claude Desktop: `egressProxyUrl` and `egressProxyPacUrl`. The second points to a PAC (proxy auto-config) script, which answers for each host and can return `DIRECT` to skip the proxy. Version v20.24353.0, dated 2027-01-05, brought three more kinds of traffic under these settings, and each has its own remedy when the proxy gets in the way.

**Microsoft 365.** The change to the built-in Microsoft 365 connector applied where the `egressProxyPacUrl` script sends Microsoft Graph direct. In that case the connector began following the script for its other hosts too. If the proxy can't carry Microsoft sign-in, SharePoint, or `*.svc.ms`, the script should return `DIRECT` for those hosts.

**Git.** The app's own Git traffic over HTTPS moved onto the proxy named by either setting, and sessions started using that proxy even when the script answers slowly. Exceptions go in `NO_PROXY` in Claude Code's managed settings, which lists the hosts that the proxy can't carry. A first managed setting can turn off other policies, so an administrator adding one for the first time should follow the procedure "Add a key to Claude Code managed settings".

**WSL.** Code sessions in WSL (Windows Subsystem for Linux) were changed to use the proxy that `egressProxyUrl` or `egressProxyPacUrl` names. Where the proxy inspects TLS, its certificate belongs inside the WSL distribution, installed before the update.

The three remedies therefore sit in three places: the PAC script, Claude Code's managed settings, and the WSL distribution.